Not every 503 from the Compliance API local session endpoints comes from load. Sometimes the API cannot yet evaluate a retention or data-handling setting for sessions in the request, a state tied to the data and settings of the organization that ran them. Since this may last a long time, an export should not pause mid-pagination to wait it out. The message ends `for this session` plus "Try again later." on retrieve and messages calls, and on list calls it reads:

```text
The local-sessions index cannot currently evaluate retention overrides for this page. Try again later.
```